The `server` block of an MCPB v0.4 manifest is the launch configuration for the local MCP server inside the bundle. Its `type` is `"node"`, `"python"` or `"binary"`. Its `entry_point` is a relative path to the main file and is informational only. Its `mcp_config` holds `command` (the executable to launch), `args` (the argv array) and `env` (environment variables). A Node server looks like this:

```json
"server": {
  "type": "node",
  "entry_point": "server/index.js",
  "mcp_config": {
    "command": "node",
    "args": ["${__dirname}/server/index.js"]
  }
}
```

Here `${__dirname}` stands for the absolute path of the unpacked bundle directory.